Before upgrading an SDK or the `ant` CLI, look for code that matches plugin scan reasons by exact text. Releases that send the `ce-plugins-2026-09-01` header received hyphenated values like `credential-exposure`, whereas requests lacking the header received underscores in place of hyphens, as in `credential_exposure`. The difference dates from December 14, 2026, and affects the `content_scan.reason` field in responses from the Claude Enterprise Plugins API.